The night before a filing, a public defender realizes that her motion leans on a decision from years ago. She needs to know how that decision has been treated since, and she wants to see which other cases refer to it.

The Descrybe Connector offers both checks. It is part of Descrybe Legal Engine, a plugin listed in the Claude marketplace, and it gives Claude access to legal research tools for working with U.S. primary law. The listing says it can check case treatment status and find citing cases, meaning cases that cite the one in question. Its tools include `check_case_status` and `find_cases_that_cite`.

With the connector added, she can name the decision, ask Claude to check its treatment status, and then ask for the cases that cite it.